A Claude Code session can show up in the session picker of a directory other than the one it started in. Sessions are stored per project directory, so a session that has been relocated to a new directory's project storage is listed in that directory's picker from then on. Moving the session with the `/cd` command is what relocates it.